Rafael builds a tutoring app on Zoom Video SDK. His control connection is open, but he has a session ID rather than a meeting ID and cannot tell which field of the first message should hold it.

In the manual RTMS WebSocket example of the Zoom plugin for Claude (`anthropics/knowledge-work-plugins`), that first message on the signaling (control) WebSocket is SIGNALING_HAND_SHAKE_REQ, `msg_type: 1`. Its `meeting_uuid` field also takes a Video SDK `session_id`, so Rafael puts his value there.

```javascript
ws.send(JSON.stringify({
  msg_type: 1,                    // SIGNALING_HAND_SHAKE_REQ
  protocol_version: 1,
  meeting_uuid: idValue,          // Works for both meeting_uuid and session_id
  rtms_stream_id: streamId,
  sequence: Math.floor(Math.random() * 1000000),
  signature: signature,
  media_type: 9                   // AUDIO(1) | TRANSCRIPT(8)
}));
```

The request also carries `protocol_version: 1`, the `rtms_stream_id`, a random `sequence` number and the `signature`. The `media_type` of 9 combines AUDIO, which is 1, with TRANSCRIPT, which is 8.